**Attendee and host compared in Zoom's React Native meeting embed**

"React Native Meeting Embed" is a use-case guide in the partner-built Zoom plugin for Claude, kept in the anthropics/knowledge-work-plugins repository on GitHub. Its subject is getting Zoom meetings into a React Native mobile app. It is intended for an iOS/Android app that is already on React Native, that needs Zoom meetings to be joined or started within its navigation, and whose builders prefer the Zoom Meeting SDK UI from the React Native wrapper to a custom video stack.

Joining and starting correspond to two roles, attendee and host. The guide's typical flow has four steps, and the roles differ at only one of them.

| Step | Attendee | Host |
|---|---|---|
| 1. Token | Backend issues an SDK JWT for the mobile client | Same |
| 2. Initialization | App calls `initSDK` | Same |
| 3. Entering the meeting | App joins with `joinMeeting` | App starts with `startMeeting`, using a ZAK |
| 4. Lifecycle and teardown | App handles the meeting lifecycle and calls `cleanup` during teardown | Same |

The SDK JWT and the ZAK are the two tokens in this flow. The SDK JWT comes first, ahead of initialization, whichever role the user has. The guide lists the ZAK only beside `startMeeting`, the host's call. An app that serves both kinds of user would choose between `joinMeeting` and `startMeeting` at step 3, with `initSDK` before that choice and `cleanup` at teardown in either case.